**Bypassing cached content in web fetch**

A developer who needs web fetch to bypass cached content in the Claude beta Messages API can use a parameter named `use_cache`. The API's tool union, `BetaToolUnion`, lists several versions of the web fetch tool, and the one that Anthropic's reference describes as "Web fetch tool with use_cache parameter for bypassing cached content" is `BetaWebFetchTool20260309`.